A data engineer named Tobias is writing a small script to inspect each shell command before Claude Code executes it. He assumed the command would arrive as a command-line argument, so his script reads `$1` and always finds nothing.

His script is a command hook on Claude Code's `PreToolUse` event, which fires before a tool call executes. Claude Code delivers the tool input to a command hook as JSON on stdin. For a Bash call it looks like this:

```json
{ "tool_name": "Bash", "tool_input": { "command": "rm -rf /tmp/build" }, ... }
```

The shell command sits in `tool_input.command`, and the tool's name in `tool_name`. Tobias should parse stdin instead, for instance in Bash with `jq` installed and on his `PATH`:

```bash
COMMAND=$(jq -er '.tool_input.command // ""')
```